**How to start self-service analytics with Claude from zero**

These steps draw on advice that Anthropic's data team published on June 3, 2026.

**Build the three basics first.** The team says a handful of canonical datasets, a few dozen offline evals (question and answer pairs) and a thin knowledge skill will capture most of the upside. Its other practices were added once those existed.

**Write the skill's frontmatter.** The team published the skeleton of its main warehouse skill, keeping the real file's structure and replacing internal specifics with bracketed placeholders. The skeleton shows the kinds of sections the team found worth writing down and isn't meant to be copied verbatim. It opens this way:

```
---
name: [warehouse-skill]
version: [x.y.z]
description: "IF the user asks to query [the company]'s data warehouse for any
  [list of business domains] question — THEN invoke this skill. DO NOT invoke
  for [adjacent engineering tasks] or questions with no data-warehouse component."
---
```

There are three fields: `name`, `version` and `description`. The description states a trigger in IF/THEN form and then lists the cases that the skill excludes.

**Agree on principles before adding more.** Since not every practice fits every data team, Anthropic's team suggests asking the organization five things: how much a correct answer matters today compared with the future, how business complexity will change, how technical the audience is, what the company will spend for better accuracy, and how comfortable it is around access controls and internal data privacy.

**Aim the work at three failure modes.** Whatever the route, the team reports that its greatest gains came from addressing each of them: collapsing ambiguity into a single governed answer, making the answer easily discoverable, and flagging when either has gone stale.